The document type you assign to retrieved text controls how finely Claude can cite it under the Claude API's citations feature, which returns supporting passages for Claude's claims. In RAG (retrieval-augmented generation), the retrieved pieces are called chunks. Putting each RAG chunk into its own plain text document lets Claude cite specific sentences inside that chunk, because the API splits plain text into sentences. Putting the chunks into one or more custom content documents suits two other cases: you want no additional chunking at all, or you want to customize how any additional chunking is done.